**Q: Canvas pre-filled a few placements when I started the LTI key for Claude. Should I just leave those and move on?**

Anthropic recommends otherwise. Under **Placements** in the Claude LTI Developer Key in Canvas LMS, remove the default placements and add these two instead:

- "Course Navigation"
- "Assignment Edit"

This is a recommendation for administrators setting up the Claude LTI, the LTI 1.3 integration between Canvas and Claude for Education. Placements come right after you set Privacy Level to Public under Additional Settings. Once the two placements are in, click "Save" and toggle the key's state to On.